Playground in Anthropic's Claude Console includes templates for API features. Anthropic names code execution and web search as examples, describing the set as templates "for features like code execution and web search," so those two are illustrations and are not presented as the complete list. The templates were announced in the changelog entry that renamed Workbench to Playground.